An interactive PDF form created by Claude opens in any PDF reader. Recipients click into a field to type, choose an option from a dropdown, or check boxes. When they complete the form, their responses save with the PDF, and they can send the file back to whoever distributed it. A conference attendee, for example, can enter a name, select a ticket type and return the completed registration.